**Troubleshooting: 400 errors from Managed Agents session budgets**

A session budget in Claude Managed Agents (beta) is a hard cap on one session's list cost, its consumption priced at public list rates. Budget-related rejections come back as 400 errors. Match your situation to one of the cases below.

**A `user.message` was refused.** The session is at or over its budget, and events that start new work are rejected in that state. The error names the settle events that are still accepted: `user.tool_confirmation`, `user.tool_result`, `user.custom_tool_result` and `user.interrupt`. Change or remove the budget to resume the work it paused.

**The new cap was refused.** A budget at or below what the session has already consumed is not allowed. Read `usage.list_cost` and choose a value a cent or more above it.

**Adding a budget failed.** A session created without a budget cannot gain one later, and neither can a session whose budget was removed.

**The value is malformed.** `max_list_cost.amount` must be a whole number of cents greater than zero. A decimal such as `"25.00"` fails, as do zero and negative values; $25 is written `"2500"`. A `currency` other than `USD` fails too.

**Creation failed with a message that no list price is available for the model.** The platform can budget only what it can price. Look for a model without a public list price in three places: the session's agent, the agents in the `predefined_agents` list of `subagents` or `workflows`, and the advisor in the agent's multiagent configuration.